An executive assistant is writing an internal guide for managers who will use Claude with Windmill. She has reached the part about one-on-one meetings and wants to record the exact operation names, plus anything related to looking up help.

The Claude marketplace listing for the Windmill HR connector names four tools for 1:1s, written with hyphens:

```
one-on-one-events_next
one-on-one-events_query
one-on-ones_calendar_query
one-on-ones_create
```

It also lists three others:

```
help_center_page_load
help_center_search
load_resources
```

For her guide, she can pair the first group with the listing's description of the 1:1 feature: creating recurring 1:1s, preparing and updating shared agendas, and checking upcoming meetings. Managers make these requests by asking Claude in plain language.